Fourteen evidence-based skills, covering visibility in sampled AI answers, prompt panels, brand mentions, citations, recommendations, competitive gaps, factual accuracy, variation and reporting across AI assistants: that is how one Claude marketplace listing describes its contents. Someone studying how a brand appears in assistants' responses can find this set on claude.com under the plugin name AI Visibility - Automations.app.